Marta maintains a help-desk bot for a university library. Every place in her code that needs a search calls one engine, calls the other, and then stitches the two lists together by hand. The same stitching now appears in four files.

That job belongs in one coordinator, like the Python `Retriever` class from the multi-index RAG (retrieval-augmented generation) pipeline in Claude Academy's course Building with the Claude API. The `Retriever` does three things in order. It forwards the user's query to every index that it wraps, which in the course are `VectorIndex` (semantic search with embeddings) and `BM25Index` (lexical search). It collects the results from each. Then it merges them with reciprocal rank fusion, a technique that scores each text chunk from its rank in each list. Marta's four call sites would each call the `Retriever`'s `search()` method and receive one sorted list.